A key for the parent organization is the only key that returns account-level activities from the Compliance API Activity Feed. These are activities that belong to a member's account and have a `null` `organization_id`, such as `trusted_device_enrolled`. An organization that has no parent organization does not receive them. With a key for one linked organization, a request returns that organization's copies of sign-ins and sign-outs in their place.